**Allow local MCP servers** is a switch on the Enterprise Admin Console's **Connectors** page. When it is off, Claude Code 2.1.335 or later doesn't start the local (stdio) MCP servers that developers, projects, and plugins add. Those servers disappear from `/mcp` in Claude Code, so the admin should tell developers. A hook that checks tool calls through one of those servers stops checking the calls. The switch doesn't cover MCP servers at a URL, including a `localhost` address.